The "Removed" heading in `changelog.mdx` is one of two places where the Model Context Protocol (MCP) records that a specification feature has been removed. The other is the deprecated registry at `docs/specification/draft/deprecated.mdx`, the single list of every feature in a Deprecated or Removed state. MCP's Feature Lifecycle and Deprecation policy calls for both entries when Core Maintainers remove a feature. "Removed" is a standing changelog heading, alongside "Deprecated" and Major/Minor/Other.